A product strategist is preparing a board presentation and wants a case of a company that put AI into what it offers customers while also adopting it for its own staff. IDC did both with Claude, according to an article dated Oct 28, 2026 on Anthropic's Claude enterprise announcements page. The article is titled "IDC brings Quanta into Claude and adopts Claude across the company". It reported two moves. First, IDC integrated Claude as part of Quanta, which is IDC's platform. Second, IDC rolled Claude out across its own business. The strategist can give each move its own line on the slide, one for the Quanta integration and one for the company-wide rollout, and credit both to Anthropic's Oct 28, 2026 article.